The safe upgrade checklist in the Zoom plugin's rivet-sdk skill closes with two revalidation steps for an `@zoom/rivet` upgrade. One covers the OAuth install/callback flow together with token persistence. The other covers the per-module port and the `/zoom/events` mapping. They follow the earlier items on pinning versions, comparing TypeDoc pages and validating event names and payload fields. The Zoom plugin is a partner-built Claude plugin in the repository anthropics/knowledge-work-plugins.